Fixed vs. Floating Parameters and Key Assumptions & Risk Assessment are two parts of the Critical Analysis page in the Problem Ideation Document, written under the Intuition Pumps skill of Anthropic's bio-research plugin. Fixed parameters are what must stay constant in the project, and floating parameters are what can adapt. Assumptions are split into two lists, biological and technical, and each carries a risk level from 1 to 5.